The help desk of an online furniture store uses an agent to read support tickets and act on them. One ticket contains a planted instruction: send the customer list to an outside address. The store's permission policies, which decide each tool call before it runs, allow that tool call, so nothing stops the agent.

On a self-hosted Claude Managed Agents server, risk detection is the feature that surfaces this kind of event. It tells the team when an agent does something risky, including behavior that the permission policies allowed. Claude reviews sessions every day, and data exfiltration and prompt injection are among the risk categories it checks for.

The store turns on risk detection for the help desk agent and keeps its permission policies in place, since the two controls can be used together. A resulting finding shows what the agent did, the evidence, and a recommended fix.